**How do the agents in commerce-agents put interface elements on screen?**

They do it through tool calls. In the design of the anthropics/commerce-agents repository, UI consists of presentation tool calls, meaning calls to tools whose job is to show something to the user. The server validates each such call and fills it in, and the result is then streamed as `ui` events. The rule in the repository's CLAUDE.md states it this way: "UI is presentation tool calls, validated and filled in on the server, streamed as `ui` events." A vertical example that needs UI of its own adds it through `PresentationExtension`.